`commands/code-review.md` is the command file of the Code Review Plugin in Anthropic's claude-plugins-official repository, and it is where the focus of a review is customized. Editing it lets a user add agent tasks or modify the existing ones. The plugin's README gives four examples of additions: security-focused agents, performance analysis agents, accessibility checking agents and documentation quality checks.